**What comes back after a successful marketplace update?**

*I'm writing the parsing code. What does the response look like when I set a plugin marketplace's default?*

The Plugins API's Update Plugin Marketplace endpoint (`POST /v1/organizations/plugin_marketplaces/{marketplace_id}`, for Claude Enterprise organizations without HIPAA readiness enabled) returns a `BetaPluginMarketplace` object. A sample 200 response:

```json
{
  "id": "marketplace_01HxQ3v9KpZ2mTn8RwLc4Ys7",
  "created_at": "2026-03-14T09:26:53.589793Z",
  "default_installation_preference": "auto_install",
  "last_sync_ended_at": "2026-03-14T09:26:53.589793Z",
  "last_sync_read_sha": "9fceb02d0ae598e95dc970b74767f19372d61af8",
  "name": "engineering-tools",
  "owner": {
    "type": "organization"
  },
  "source": "directory",
  "sync_status": "success",
  "type": "plugin_marketplace"
}
```

In this sample, `owner` is a nested object whose `type` is `"organization"`, `source` is `"directory"`, `sync_status` is `"success"`, and the object's own `type` is `"plugin_marketplace"`.